A developer building a fleet-maintenance report writer on AKS registered the company's Microsoft Entra tenant with Anthropic. She finds a token file in the pod at the path in `AZURE_FEDERATED_TOKEN_FILE` and assumes she can hand it straight to Anthropic under that registration.

The file is a Kubernetes-projected service account token signed by the cluster's OIDC issuer, so Entra did not issue it. Reaching the Claude API through Entra Workload Identity takes two hops:

1. The pod submits the projected token to Entra's token endpoint, `https://login.microsoftonline.com/<TENANT_ID>/oauth2/v2.0/token`, as a federated `client_credentials` assertion and receives an Entra access token.
2. That Entra token goes to Anthropic's `POST /v1/oauth/token`, which returns an Anthropic access token for calling Claude.

The federation rule, which matches token claims, sees the Entra token from the first hop. The Anthropic SDK performs the second hop when given a token provider.